A security analyst at a regional retailer, Tobias, has been handed a request from the merchandising group: they want Claude to be able to reach the inventory database and an in-house MCP server. He asks what his own team would need to do if the company adopted Idira Secure AI Agents, the Palo Alto Networks plugin in the Claude marketplace. The plugin's listing puts the setup with the security team. Tobias's team registers each MCP server or database in Idira, and it does so once per server or database. An entry can come from Idira's curated catalog or from the company's own environment, which is where the inventory database and the in-house server belong. After registration, Claude reaches each of them through the Idira Identity Broker, the single governed path that the plugin provides.